`sandbox_egress_restricted` is an error code that the Claude API's beta Update User endpoint (`POST /v1/organizations/users/{user_id}`) can return. It comes with HTTP status 403, and the code is found in the response body as the value of `error.details.error_code`. Update User can also fail with the general HTTP errors that any Claude API method may return.